**Q: Can I slip an operator note in just ahead of the user's newest message, so that Claude reads my note first and their question second?**

Not as a `role: "system"` entry in the Claude API `messages` array, because a user message may not come directly after one. The entry has to be followed by an `assistant` turn or by nothing at all. What precedes it is restricted too: it is valid only after a user message, or after an `assistant` message that ends in server-tool use, and it cannot be the first element, `messages[0]`.

Reverse your order so that the user's message comes first and the note closes the array. This works only on models that support mid-conversation system messages; other models return a 400.

```typescript
messages: [
  ...history,
  { role: "user", content: userMessage },
  { role: "system", content: "Answer in bullet points from now on." },
]
```